**Explicit cache breakpoints in Claude prompt caching**

Explicit cache breakpoints are one form of prompt caching on Claude Platform, the feature that reuses a cached prompt prefix from a recent request to reduce processing time and cost. The developer puts `cache_control` on individual content blocks and so chooses exactly what gets cached. Automatic caching is the other form. It relies on one top-level `cache_control` field, places the breakpoint on the last cacheable block, and moves that breakpoint forward as the conversation grows.